**Q: I'm new to fintech. If our AI agent processes a payment, there's just one regulator to satisfy, right?**

Not necessarily. Anthropic's October 30, 2025 article "Building AI agents for financial services" notes that a single transaction might trigger compliance requirements from several regulators. It names the SEC, the FDIC, state banking authorities and, for cross-border payments, international bodies.

The article draws a design consequence from this overlap. Knowing which action to take is only part of an agent's job. The agent must also understand which regulatory frameworks apply to each decision it makes, and how to document its actions for different audit requirements.